**An enrollment date from before the move to Claude Academy**

A member who signed up for a course on the former course site and later brought it to Claude Academy keeps the original date on the enrollment. An Admin API report of first-enrollment times therefore shows the former site's date for that record. The former site is Skilljar, and the field that holds the time a member first enrolled is `created_at`.